A backend engineer missed Anthropic's developer conference in spring 2026 and later heard from a colleague about a hands-on session for building a first hosted agent. She wants to know what it was called, when it happened and who taught it, so she can look for it.

The session was "Ship your first Managed Agent," a workshop at Code w/ Claude 2026 San Francisco, which is Anthropic's developer conference. It took place in San Francisco, USA, on May 7, 2026, and ran for 45 minutes, from 11:00AM to 11:45AM. Gagan Bhat of Anthropic led it. Its subject was Anthropic's Managed Agents platform. Anthropic says keynotes, demos and conversations with the teams behind Claude were recorded at the conference and are ready to replay.